**How does the MCP Inspector turn my Server Card's headers and variables into a form?**

When someone imports your Server Card (the JSON description of a remote MCP server) in the web client, 2.21.0 or later, every input the remote declares becomes a field under **URL Variables** or **Headers**:

- `isRequired` puts `*` after the label, and **Add Server** stays disabled until the field is filled.
- `isSecret` masks the field, with a reveal toggle, and masks the value in the preview.
- `choices` produces a select limited to those options.
- `default` pre-fills the field.
- A fixed `value` shows the header as read-only text marked "(fixed by the card)".
- `format` number/boolean gives a number input or a switch, converted to the string form the remote expects.